**`CLAUDE_CODE_ALWAYS_ENABLE_EFFORT`**

`CLAUDE_CODE_ALWAYS_ENABLE_EFFORT`, set to `1`, makes Claude Code send the effort parameter with every request, even when it does not recognize the model ID as effort-capable. It is meant for routing through an LLM gateway or a third-party provider that serves models under custom identifiers. Models that reject the effort parameter at the API remain excluded so that requests do not fail; these include Claude Opus 4.1, Claude Sonnet 4.5, Claude Haiku 4.5, and earlier models.

```bash
export CLAUDE_CODE_ALWAYS_ENABLE_EFFORT="1"
claude
```